**Q: I've never been cold-called. What sort of basic questions does the Law Student plugin's cold-call-prep skill expect a professor to open with?**

The cold-call-prep skill in Anthropic's anthropics/claude-for-legal repository treats facts-level questions as the warm-up. They cover who the parties are, what happened, the procedural posture, what the trial court and the appellate court below did, and why the case is in the casebook, meaning what subject it illustrates.

Holding/rule questions usually come next. The skill's examples ask for the holding in one sentence, for the rule that comes out of the case (it calls this "the portable takeaway"), and for how you would phrase that rule if it were in your outline.